# How to give a deployment a graded outcome in Terraform

The `anthropic_beta_deployment` resource of the Anthropic Terraform provider (public beta) sends its `initial_events` to each session right after the session is created. One kind of event, `user_define_outcome`, states a task together with the way it is graded. Its three attributes, `description`, `max_iterations` and `rubric`, are all optional.

1. **Specify the task.** Write in `description` what the agent should produce. This string is the task specification.

2. **Choose how to supply the rubric.** The `rubric` says how to grade the outcome. It can be inline, through a `text` object with a `content` string, or it can be a reference, through a `file` object whose `file_id` is the ID of the rubric file.

3. **Write the inline rubric, if you chose one.** Plain text and markdown are both accepted, and the grader reads either as freeform text. Keep `content` within the maximum of 262144 characters.

4. **Limit the retries.** `max_iterations` counts the eval→revision cycles that run before giving up. Left unset it is 3, and the highest allowed value is 20.

```terraform
initial_events = [
  {
    user_define_outcome = {
      description    = "Compile yesterday's orders into report.md."
      max_iterations = 5
      rubric = {
        text = {
          content = "The report lists every order and ends with a total."
        }
      }
    }
  },
]
```

Here the deployment allows five cycles of evaluation and revision, two more than the default. To move the criteria into a file, replace the `text` object with the file form:

```terraform
rubric = { file = { file_id = "..." } }
```